From a shell with the gcloud CLI available, a developer can get the Google identity token that Workload Identity Federation (WIF) exchanges for a short-lived Claude API access token, without writing out the metadata server request. The token needs the audience registered with Anthropic, here `https://api.anthropic.com`, and it should include the email. The command that does this is `gcloud auth print-identity-token`:

```bash
gcloud auth print-identity-token \
  --audiences="https://api.anthropic.com" \
  --include-email
```